`.agent(...)` on the `SessionCreateParams` builder tells a Claude Managed Agents (beta) session which existing agent to use. In the Java SDK it accepts a plain ID, as in `.agent(agent.id())`, or a typed `BetaManagedAgentsAgentParams` object. The typed form carries two values, set with `.id(...)` and `.version(...)`, so the session refers to the agent by both its ID and its version.

```java
var session = client.beta().sessions().create(SessionCreateParams.builder()
    .agent(BetaManagedAgentsAgentParams.builder()
        .id(agent.id())
        .version(agent.version())
        .build())
    .environmentId(environment.id())
    .title("Quickstart session")
    .build());
```